**My Claude Code session began in auto mode and then changed to a different mode without my doing anything. Why would that happen?**

One possible explanation is a change in Claude Code 2.1.326 that affects sessions starting in auto mode by default. Such a session takes a server-managed `defaultMode` value once settings load, so a value other than auto moves it to that mode.

There is also a failure path that ends in Manual mode. It applies when two things are true together: settings fail to load with no stored copy available, and policy either fails or requires Manual. The change is described only for sessions that were in auto by default.